Customers of a custom-PC builder chat with an assistant running on Claude Managed Agents. Partway through a long conversation, every further message comes back with a 400, and the session object that the developer fetches gives no stop reason.

Check whether the session is paused at its budget, the spending cap set on it. The thin `session.status_idled` webhook payload does not carry the reason, and the session object has no `stop_reason` field. List the session's events, find the latest `session.status_idle` event, and read its `stop_reason`. That event name belongs to the session's event stream and differs from the webhook's name by the final "d".

When the value is `budget_reached`, further `user.message` events return a 400. Resending will not help: the session resumes only after the budget is changed or removed. Budget amounts are in cents, so "500" means $5.